**Q: AI Fluency for Scientists lessons: how long, and is it mostly passive?**

Short, and mostly active. In AI Fluency for Scientists, a beta course on Claude Academy, every lesson takes 2 to 7 minutes. Most of the lessons are hands-on exercises that you carry out in Claude itself. Lesson 38, "Run it twice," is an example: it takes 3 minutes and has you open two new chats in Claude, send the same benchmark prompt in each, and compare the two result tables. Across all 40 lessons the course runs about 3 hours.